`BetaManagedAgentsUserToolConfirmationResult` carries the answer to a tool call that paused for approval in a Claude Managed Agents (beta) session. The Anthropic Rust SDK code below picks its `Allow` or `Deny` variant from a boolean, `allowed`, that the developer's own approval logic supplies.

```rust
use anthropic::types::beta::sessions::events::BetaManagedAgentsUserToolConfirmationResult as Decision;

let decision = if allowed { Decision::Allow } else { Decision::Deny };
```

When nobody is watching the run, that logic should produce `Deny`. Hard-coding `allowed` to `true` so that every paused call goes through is never a correct implementation.